An on-call engineer, Dmitri, is paged because Zoom logins are failing. All he has is a four-digit number in the logs.

The `zoom-oauth` skill in the partner-built Zoom plugin (Anthropic's knowledge-work-plugins repository) uses that number to pick the first document to read:

| Error | Kind | Start with |
|---|---|---|
| 4709 | Redirect URI | `troubleshooting/redirect-uri-issues.md` |
| 4700-4741 | Token | `troubleshooting/token-issues.md` |
| 4711 | Scope | `troubleshooting/scope-issues.md` |

The skill calls 4709, "Redirect URI mismatch", the most common OAuth error. The `redirect_uri` must match the app configuration exactly, including the trailing slash and http versus https. The token guide offers a diagnostic workflow, and the scope guide explains mismatch causes. Although 4709 and 4711 fall inside the 4700-4741 range, each has its own route. Dmitri's log shows 4709, so he opens the redirect guide first.